**Q: Looking at the job summary that the proposal-builder skill in Anthropic's Small Business plugin fills in before quoting, I'd say the Gaps line is the one that really covers me as the owner. Am I reading that right?**

Yes. The skill's discovery extraction reference singles out Gaps as the line that protects the business owner. The other eight lines (Customer, Wants, the clear and fuzzy scope lines, Constraints, Out of scope, Dates and Budget signal) describe the job. Gaps describes what could go wrong. It is defined like this:

```
Gaps:          <what is missing and would change the price>
```

An item therefore belongs on that line when two things hold: the information is missing, and knowing it would change the price.